Claude Opus models differ in the size of the tool use system prompt that the Claude API adds when at least one tool is provided.

| Model | `tool_choice` `auto`/`none` | `any`/`tool` |
| --- | --- | --- |
| Opus 5.6 | 285 | not listed |
| Opus 5.5 | 286 | not listed |
| Opus 5 | 286 | 406 |
| Opus 4.8 | 290 | 410 |
| Opus 4.7 | 675 | 804 |
| Opus 4.6 | 497 | 589 |
| Opus 4.5 | 496 | 588 |
| Opus 4.1, Opus 4 | 313 | 315 |

Opus 4.7's token counts are the largest of any listed model. Opus 4.1 and Opus 4 are retired except on certain cloud platforms.